**Q: We run PR Steward on our own self-hosted environment. I assumed hitting the monthly limit only pauses it, but it says it stopped watching. Why?**

That wording is what Claude Code's PR Steward posts in your setup. When it runs in a self-hosted environment and its spend reaches the repository's monthly spend limit, it leaves this comment on the GitHub pull request:

```text
Claude PR Steward: I've stopped watching this pull request because this repository has reached its monthly spend limit
```

To get it working again, ask an Owner of your Claude organization to raise the limit, or wait for the first of the month (UTC). After that, start PR Steward again in the way the comment describes.